**Practice Review: A Support Team's Plan for Claude Tag**

A support lead wrote a short plan for using Claude Tag, the form of Claude that a team works with in its channels and threads. A colleague reviewed it line by line.

**Plan:** "Requests to Claude must follow a rigid command format."
**Review:** Drop the format. People work with Claude Tag by writing to it the way they write to a teammate, so a clear message describing the job is the normal way to ask.

**Plan:** "All Claude work from every project goes into one side channel, away from the project channels."
**Review:** Reverse this. Work should stay in the channel it belongs to. There, colleagues can see what Claude produced, correct it, and continue it when the original requester is busy. Keeping it there also means that what Claude learns benefits everyone in that channel.

**Plan:** "On day one, Claude answers questions untagged, runs the weekly report on a schedule, and looks after the backlog."
**Review:** All three are things Claude Tag can be allowed to do: replying without being tagged, repeating tasks on a schedule, and looking after something ongoing. The timing is the problem. Trust is extended in steps, and these come after Claude's results on a given kind of task have become reliably good.

**Plan:** (nothing about verification)
**Review:** Add a line. Give Claude ways to check the work, and give the team ways to check it as well. For the weekly report, someone could compare Claude's totals with the team's own figures, then schedule the report once the results hold up reliably.